**Q: What URL does `AnthropicGoogleCloud` actually hit?**

The Python SDK's `AnthropicGoogleCloud` client, which calls Claude Models on Google Cloud (Anthropic managed), assembles its base URL from your project, location, and workspace ID. The result has this shape:

```
https://claude.googleapis.com/v1/projects/{project}/locations/global/workspaces/{workspace}/invoke
```

`{project}` is your Google Cloud project ID, and `{workspace}` is your workspace ID, which starts with `wrkspc_`. This project-scoped URL takes the place of `https://api.anthropic.com`. Because the workspace already appears in the path, requests should not carry an `anthropic-workspace-id` header. An Agent Platform host such as `aiplatform.googleapis.com` would indicate the other service, Google managed.